Alpha status applied to two new official Claude API client libraries when Anthropic published them on December 17, 2024, one for Go and one for Java. By January 31, 2025, one of them had been promoted to beta, and that was the Java SDK. The Go SDK made its own move from alpha to beta later, on March 31, 2025.